**What did Anthropic plan to do with what it learned from the Claude in Chrome pilot?**

Anthropic said in August 2025 that it would use the pilot's insights to refine two things: its prompt injection classifiers and its underlying models. Prompt injection means hiding instructions in websites, emails or documents to trick an AI into harmful actions, and classifiers are safeguards that detect suspicious instruction patterns.

The company expected the pilot to uncover real-world examples of unsafe behavior and new attack patterns that aren't present in controlled tests. With those examples, it planned to teach its models to recognize the attacks and account for the related behaviors. It also intended to ensure that safety classifiers would pick up anything the model itself missed.